ABA Formal Op. 512 supervision requirements are the example that Anthropic's legal-clinic plugin uses for an ethical reminder fitted to a task: `/draft` outputs are to remind users of them. Every output is also marked as needing a student's analysis and an attorney's review, with the exact wording "[AI-ASSISTED DRAFT — requires student analysis and attorney review]". Both items belong to the output safeguards that the `cold-start-interview` skill in the anthropics/claude-for-legal repository writes into the plugin config for all of the plugin's skills.